When a Claude organization uses customer-managed encryption keys, has Zero Data Retention (ZDR), or has the HIPAA configuration applied to Claude Code (local mode) and Cowork (local mode), it can't run Claude in its Slack channels. Any single one of these is enough to make Claude Tag, the Slack app, unavailable there. The route around it is a conversation with the account team about a separate Claude organization that has none of the three policies, with the Slack workspace connected to it.